For querying and provisioning cloud infrastructure with SQL, the Claude marketplace lists a plugin whose engine is, by the listing's own account, SQL-native. That engine is exposed over the Model Context Protocol (MCP), and the command that serves it is `stackql mcp`. The plugin is named the StackQL MCP Server, and its marketplace page offers an "Add to Claude" link.